**`maxEffort` and `defaultModelEffort` for unrecognized IDs on Bedrock and Agent Platform**

`maxEffort` (a model's effort cap) and `defaultModelEffort` (the default model's starting effort) can both be without effect in one situation in Claude Desktop on third-party (3P). It arises on Amazon Bedrock and Google Cloud's Agent Platform, before Claude Desktop 20.24353.0, for a model ID that names no specific Claude model and has no `behavesAs`. Claude Desktop might not send an effort level for such a model, and then neither setting does anything. Setting `behavesAs` on the entry makes both apply.